A manufacturing engineer opens a blank Fusion document to be helpful before asking Claude to estimate a part from its drawing. Claude leaves his blank document alone and creates another one, which surprises him.

That is the first step of the path C2 build in the rfq-to-quote skill, part of the Claude for Manufacturing plugin. C2 is the normal case, in which an internal estimating model is built from the customer's drawing. The skill tells Claude to create a new document, named for the inquiry, line, part and revision, even when the open document is empty. Its stated reason is short: "The open document is the user's." The same step rules out two other places to build: never a customer file, and never an existing model. The engineer will find the estimating model under a name that ties it to that quote line.